Workspace-wide requests from Claude Tag never match a `channel_principals` entry in the sample gateway from anthropics/claude-tag-wif-gateway-sample. The reason lies in the identity token: the value that this channel-based mapping looks up is included only when Claude is working in a single Slack channel, and a request that spans the workspace arrives without it. The missing claim is `slack_channel_id`.